**Agent with MCP servers is created. Credentials sit in two different vaults. Am I limited to one vault per session?**

You can attach both. In the Claude PHP SDK, `vaultIDs` on the beta Managed Agents call `$client->beta->sessions->create()` is an array. List each vault (the store for MCP credentials) that holds credentials for the agent's MCP server URLs. The call also takes the agent reference, the environment ID and `asyncTools`:

```php
use Anthropic\Beta\Sessions\BetaManagedAgentsAgentParams;

$session = $client->beta->sessions->create(
    agent: BetaManagedAgentsAgentParams::with(
        id: $agent->id,
        version: $agent->version,
    ),
    environmentID: $environment->id,
    asyncTools: ['type' => 'enabled'],
    vaultIDs: [$githubVault->id, $slackVault->id],
);
```

With a single vault, pass `vaultIDs: [$vault->id]`. The agent must already exist, and this `::with()` form assumes PHP SDK 1.0.0 or later.